The microsoft-ads-experiments skill, found in the Microsoft Ads Optimizer plugin made by Automations.app, designs controlled experiments for Microsoft Advertising. Those experiments can test bidding, messaging, landing pages or targeting. The skill produces the design only and does not launch any campaign.